**What it takes for the MCP Inspector to use card extension data**

Before the MCP Inspector web client (since 2.21.0) acts on extension data from a Server Card, such as the signing keys that the Events webhook receiver uses, the card's delivery has to qualify. The card, a JSON document describing a remote MCP server, must arrive over HTTPS from the same origin as the remote's URL, without a cross-origin redirect. Entries that fall short are never used. Those that qualify carry the **Trusted** badge in the **Extensions info** list, which covers every `extensionsInfo` entry on the card's remotes.